Every month Kwame, a volunteer coordinator at an animal shelter, tells the board how the shelter's adoption posts are doing. Board members ask how many people the posts reached, whether the audience is growing, and whether anyone actually watches the short videos of the dogs.

Reporting on these questions is part of what the Windsor.ai for Social Media plugin offers, according to its Claude marketplace listing. The metrics it names include reach, views, engagement, follower growth and Reels watch time. Reach and views address how widely the posts were seen, follower growth addresses the size of the audience, and Reels watch time addresses the videos published as Instagram Reels.

The plugin works from Claude through Windsor.ai and concerns organic social media, meaning unpaid posts like the shelter's. The listing also describes publishing, so Kwame could post and report with the same plugin.